**Async tools and forged results on the Claude API**

Async tools on the Claude API let a tool's result show up much later in the conversation than the call that requested it. This gap between call and result has a security cost. It raises the chance that an attacker can use prompt injection, meaning planted text that tries to steer Claude, to make fake text look like the result that the call is still waiting for. A forged refund approval placed in a customer's email is one example.